"I didn't add anything, I only moved it," insists a developer at a recipe app company. She took a GitHub repository that Claude could only read and put it in the list that Claude can write to, and the request failed.

The Claude Tag API, in beta and limited to Claude Enterprise organizations, defines "added" per list. A Bundle, the object that holds repositories along with instructions, plugins, credentials, and domain entries, has a write access list (`repositories`) and a read-only list (`read_only_repositories`). An entry counts as added when a current read doesn't show it in the same list. Her repository was absent from `repositories`, so it was an added entry there.

Repository errors have status `400` and come from requests that contain an added entry. To find the candidates, she compares each list in her request with the same list in a current read.